In-house M&A counsel needs to find one target company's lease among many reviewed documents and read its answers across. Knowing the grid's layout makes that quick. The `Review` sheet is the main grid of the workbook defined by the Excel Output Spec of the tabular-review skill, in Anthropic's corporate-legal plugin (repository anthropics/claude-for-legal).

Row 1 is the work-product header, a merged cell whose text comes from the `## Outputs` part of the plugin config. Row 2 holds the column labels. From row 3 onward, each row is one document. Column A gives the document name or path, which is where counsel looks for the lease. Columns B onward hold one column per schema column, meaning the defined questions of the review, and they appear in schema order.